**Is `last_miss_cause` in the Claude Code status line JSON just a string? What values should I expect?**

No, `prompt_cache.last_miss_cause` is an object, and the reasons are in its `causes` array. That array holds one or more cause names for the latest prompt cache miss, so a single miss can be listed with several. Examples include `tools_changed`, `system_prompt_changed`, `ttl_expired_5m`, and `likely_server_side`. Those four are examples, so have your status line script print whichever names arrive. You need Claude Code v2.1.260 or later, and the object can be `null`. In Python:

```python
import json, sys

data = json.load(sys.stdin)
cause = (data.get('prompt_cache') or {}).get('last_miss_cause') or {}
print(", ".join(cause.get('causes', [])))
```